**What "set up" means in the Claude Tag API**

The Claude Tag API manages Claude Tag's settings for Slack channels and workspaces. It is in beta, uses the beta header `experimental-claude-tag-2026-10-21`, and is offered only to Claude Enterprise organizations. Two ideas decide what the API shows you: ownership and setup.

Ownership comes from a connection. An organization owner links a Slack workspace to the organization in claude.ai, and for as long as that link stays active, the workspace and all of its channels belong to the organization. Anything outside your ownership is hidden: asking for someone else's channel or workspace produces a `404` that looks exactly like the one for an object that doesn't exist.

Setup is a narrower condition. A channel or workspace counts as set up once Claude Tag keeps a settings record for it. Before that record exists, the object has no ID in the API and is absent from every list the API returns. An owned channel can therefore be invisible to the API, and the complete roster of a workspace's channels has to come from Slack.

Workspaces usually gain their record at the moment an owner connects them. A Slack Enterprise Grid is handled differently: after the owner connects it, as many as 200 of its workspaces are set up a short time later.

Channels have three routes to a record:

1. A person sets the channel up in claude.ai.
2. Claude gets its first use there, typically because someone added Claude to the channel in Slack.
3. Your code calls Set Up Slack Channel, passing Slack's own IDs for the workspace and the channel.